**An empty variable can turn a cleanup into a root deletion**

When `$DIR` has no value, `rm -rf "$DIR"/*` expands to a removal from the filesystem root. `rm -rf "$1"/*` expands the same way if nothing in the command supplies `$1`, and `$@` behaves alike. Claude Code anticipates this. It treats a glob or trailing slash directly under a shell variable, or under a positional parameter that the command leaves without a value, as a critical-path removal, meaning an `rm` or `rmdir` aimed at a directory it protects.